**Troubleshooting: a TypeScript Agent SDK run stops, fails to start or loses a result**

Each check below reads a field on `SDKResultMessage`, the result message that Claude Code writes.

**The process exits before any work happens.** Look for a result with subtype `error_during_execution`. On a known startup failure, Claude Code writes one before exiting, and from Agent SDK v0.3.274 its `startup_failure_reason` says why Claude Code refused to start. A missing `origin` on that result is expected. The field holds the origin that Claude Code assigned to the triggering user message, not an echo of yours, and results emitted before any user turn have none. It is also absent on turns started by a message with neither `origin` nor `isSynthetic`.

**The loop ended and the cause is unclear.** Read `terminal_reason`. Its value is one of `"completed"`, `"max_turns"`, `"tool_deferred"`, `"aborted_streaming"`, `"aborted_tools"`, `"hook_stopped"`, `"stop_hook_prevented"`, `"background_requested"`, `"blocking_limit"`, `"rapid_refill_breaker"`, `"prompt_too_long"`, `"image_error"`, `"model_error"`, `"api_error"`, `"malformed_tool_use_exhausted"`, `"budget_exhausted"`, `"structured_output_retry_exhausted"`, `"tool_deferred_unavailable"` or `"turn_setup_failed"`.

**A result seems to be missing.** Compare `result_index` values (Agent SDK v0.3.268 or later, on success and error results). Numbering starts at 0 and spans every result the process writes. Because a result whose write fails still consumes its number, a sequence such as 0, 1, 3 shows that one was lost.

**You suspect the login is near its end.** Check `credential_expires_at`, an ISO 8601 timestamp for the expected end of the stored claude.ai login or Enterprise Admin Console sign-in, whichever comes first. The login can end up to three days before its date. The field needs v0.3.318 or later (v0.3.347 for the Admin Console sign-in), and it is absent for other credentials or when no date is known.